The final `message_delta` event of a Claude Messages API stream includes a `usage` object, and a request that used web search gets its search count there. The count is nested as `"server_tool_use":{"web_search_requests":1}`. Four token fields accompany it: `input_tokens`, `cache_creation_input_tokens`, `cache_read_input_tokens` and `output_tokens`. This event ended an example `claude-opus-5-6` response:

```sse
event: message_delta
data: {"type":"message_delta","delta":{"stop_reason":"end_turn","stop_sequence":null},"usage":{"input_tokens":10682,"cache_creation_input_tokens":0,"cache_read_input_tokens":0,"output_tokens":510,"server_tool_use":{"web_search_requests":1}}}
```